**Customer name first, policies second?**

*Hi! My support bot's Claude API prompt starts with the customer's name and order details, then a long block of store policies that never changes. It reads naturally to me. Is that layout fine for caching?*

Flip it. Prompt caching works on a prefix, the beginning of the prompt, so unchanging content belongs at the start and whatever varies belongs after it. Here that means store policies first, then the customer and order details. One caution: reordering isn't invisible to the model. It now sees a different prompt, even though the words are the same. Run the new ordering through your eval, the test set you use to judge answer quality, before you ship it.